# Three kinds of control in the breakdown-to-next-report skill

The `breakdown-to-next-report` skill, part of Anthropic's Claude for Manufacturing plugin, proposes causes for a machine breakdown and passes the result to the next production report. Three of its rules concern human control and safety, and each works differently.

| Control | What kind of rule it is | What it means |
|---|---|---|
| The technician's step (step 4) | A natural pause, not an approval gate that the plugin enforces | A person is working the ranked list of causes at a physical machine, and the chain has nothing to do until they finish |
| Advisory diagnosis | A limit on what the skill does | The output is a draft that the technician applies, never an automatic ticket update, and nothing in the skill writes to a system |
| Safety first | An ordering rule that outranks the sequence | Any safety implication of the failure surfaces before any diagnosis, and a diagnosis suggestion must never precede a safety flag |

The advisory limit has a stated reason. For a connector to a CMMS (computerized maintenance management system), the write scope for closing or updating work orders is unconfirmed, and Limble's is not public.

The pause is not enforced, and a record can reach the report without it, so the skill requires the record to say whether step 4 happened. The `technician_step` field takes one of three values:

- `confirmed`: the technician came back with a confirmed or corrected cause.
- `pending`: the chain is still waiting.
- `skipped`: the record was folded in with no technician step, as in a test, a demo, or a request to "put it in the report now".

The value appears in one line of the output and beside the cause in the report, because "cause proposed, technician step skipped" reads differently from "cause proposed, technician still working".